Results that have no call to answer are the risk of hand-writing a summary at the wrong moment. When a Claude API message thread using threshold compaction (beta) gets a `compaction` block with `null` content, your own summary is a legitimate fix only if no async tool call is running. Dropping `thread` and sending the whole conversation is the other non-retry fix, and it is the route to take when a call is running and the stop reason is `"refusal"`. Such a request also accepts `instructions`.